A backend developer maintains an inventory-lookup server that Claude Code reaches through MCP (Model Context Protocol) over HTTP. Calls from his laptop show up inside the session's trace, while calls from a colleague's laptop appear as unrelated records, although both have tracing on. The colleague routes model traffic through a company proxy.

The difference is `ANTHROPIC_BASE_URL`. With beta tracing active, Claude Code adds the `traceparent` header, which carries W3C trace context, to MCP requests over `http` or `sse`. By default it does so only when `ANTHROPIC_BASE_URL` is unset or points at the Anthropic API. The colleague's variable points at the proxy, so her MCP requests go out without the header.

If that proxy accepts unrecognized headers, she can set `CLAUDE_CODE_PROPAGATE_TRACEPARENT=1`, which also passes context to model requests and local commands.